A computer science student working through a side project finds a bug in a Model Context Protocol (MCP) SDK and, on the same afternoon, a confusing sentence in the protocol's specification. So far she has kept a local patch and a note to herself, and she wonders where fixes like these belong.

Contributing directly is one of the ways to take part in MCP, and the MCP contributing guide is the document to read. It covers three targets: the specification, the SDKs, and tooling. Her SDK patch and her wording fix both concern things that the guide covers, so she should start there for each. If her interest grows, the MCP roadmap last updated on 2026-11-16 has a priority area called Improved SDK Developer Experience, with work assigned to the SDK Working Group and room for more contributors.